PauseDeployment has a narrower effect than its name may suggest. In Claude Managed Agents (beta), it suppresses only the scheduled triggers of a deployment, meaning the firings that come from the cron schedule. Manual runs remain allowed for the whole length of the pause. After the first request below, the second still starts a run immediately:

```
POST /v1/deployments/{deployment_id}/pause
POST /v1/deployments/{deployment_id}/run
```

No unpause call is needed between them.